`data_retention_exemption` is the feature entry on a Claude API user profile that reports whether Anthropic approved an end customer (a platform's own customer) for zero data retention (ZDR). It sits under `programs.efs.features` in the retrieved profile, and its `status` looks like this after approval:

```json
{
  "programs": {
    "efs": {
      "features": {
        "data_retention_exemption": {
          "status": "active"
        }
      }
    }
  }
}
```

Any other value, or an absent status, means that the end customer's requests remain in the platform's workspace with 30-day retention.